**A teammate handed me a list: Docker, cosign, a registry, a root CA file. Does every proxied MCP tunnel need all that?**

It doesn't. Those items matter when you build images for a forward proxy that intercepts TLS. In that case, a Claude Enterprise MCP tunnel calls for:

- Docker
- cosign 3 or later
- a container registry
- your choice of certificate option
- your network team's copy of the forward proxy's root certificate authority (CA) certificate

Ask your network team whether the proxy intercepts TLS. If it doesn't, the work comes down to three steps: set the forward proxy's address in `HTTPS_PROXY` on the setup component and the tunnel client, configure the forward proxy, and continue the deployment.